A property manager uses Claude to pull details from maintenance reports. When a detail is wrong, a colleague rereads the report. She wants to turn that spare checking time into a pass mark for candidate models.

That pass mark is an accuracy floor, the share of test cases a Claude model must get right before it ships. Claude Academy's fictional engineering consultancy, Meridian, shows the arithmetic. Each month, one prompt extracts the project ID, the schedule status, and the top risk from 50 project reports in Markdown. A wrong answer means checking that report by hand, which takes about 5 minutes. Meridian's engineers can absorb 5 such checks a month. Since 5 of 50 is 10%, the floor is 90%.

The property manager does the same: she divides the rechecks her team can absorb by the monthly report count and subtracts that share from 100%.